The session budget of a Claude Managed Agents session caps that one session's list cost, which the platform meters for tokens, web searches, and session running time. Its amount is written in cents, so "500" means $5. On reaching the cap, or a fraction past it, the session pauses and reports `stop_reason: budget_reached`. Raising the budget lets the session resume.